Can your team open the API request and response copies kept by a workspace after your organization gets Enterprise Frontier Safeguards (beta) on Claude Platform? It can under one of two conditions, and not otherwise. One depends on Anthropic, which may flag a copy for your review. The other is a step that you take yourself: connecting **Safety Case and Transcript storage**.